Only the message of an error may be wanted when an `ant` command fails, without the rest of the error response. Anthropic's CLI for the Claude API lets failures be shaped the same way successful responses are. It still writes the request's method, URL and status to stderr. The message is on stderr too as of `ant` 2.17.0, or on stdout before that version. The flag that selects the message is `--transform-error`, given the path `error.message`, as in this Claude Managed Agents (beta) call:

```sh
ant beta:agents retrieve --agent-id bogus --transform-error error.message -r
```